When a user of Anthropic's `ai-governance-legal` plugin says "onboard me", "configure ai governance" or "set up ai governance plugin", the plugin's setup interview is meant to run. The same holds if the practice profile, the file that records how the team works, has never been created or has `[PLACEHOLDER]` markers left in it. The skill intended for all of these cases is `cold-start-interview` from the `claude-for-legal` repository, and a user can call it directly by typing `/ai-governance-legal:cold-start-interview`.